**Q: I changed several Claude Tag settings for a Slack channel in one request, and one value got rejected. Were the others saved?**

They were not. The Claude API's beta Update Slack Channel endpoint, `POST /v1/organizations/claude_tag/slack_channels/{id}`, is all-or-nothing per request: when any one value is refused, none of the settings in that request is stored. The channel is not left with half of your changes applied.

To recover, correct or remove the refused value and send the request again with all of the settings you still want changed, including the valid ones from the failed attempt. "Partial update" on this endpoint means that omitted settings stay unchanged. It does not mean that a request can partly succeed.